# Questions and answers: Claude Desktop approval prompts that changed in August 2026

**The app asked me to allow a Bedrock or Vertex endpoint. Why?**
In third-party (3P) deployments, a bootstrap server can deliver settings to the app. Starting with v1.30096.1 (2026-08-13), users who had entered the bootstrap server URL themselves, in Settings or a local config file, were asked once to allow a server-delivered `inferenceBedrockBaseUrl` or `inferenceVertexBaseUrl` before it took effect. It was the same prompt that `inferenceGatewayBaseUrl` already showed.

**A colleague never saw that prompt.**
Managed deployments saw no change. A deployment counts as managed here when device management sets the bootstrap URL or when `trustBootstrapDelivery: true` is configured.

**Can I accept some delivered settings and decline the rest?**
Not after v1.32352.0 (2026-08-17). For a 3P bootstrap URL that was configured locally rather than by device management, settings needing user approval became all or nothing. Nothing takes effect until you choose Allow. Choosing Quit closes the app, which asks again at the next launch.

**What is "Trust and resume" on an imported session?**
It is the one-time confirmation that v1.30096.1 added to the 3P `claudeAiImport` feature. An imported session asks for it before Claude continues that session for the first time. Sessions imported before the update were covered as well.

**Where did "Allow all browser actions" go in Cowork?**
Version 1.32352.0 took that option off the Claude in Chrome permission cards. Allow each website instead. The switch in Settings did not change in that release.